After a long build, Omar, founder of a freight-quoting startup, could not say which pieces his agent actually uses, how each is set, or which ones he skipped on purpose.

The `wrap-up` skill in the GitHub repository anthropics/launch-your-agent answers with a table headed "Here's what you built". It has one row per Claude Managed Agents primitive, meaning a building block such as a Session or Vault, that now exists. Each row gives an emoji, one plain sentence on what the primitive is, what it is set to, its live ID, and which card on the overview page shows it. Primitives deliberately not used appear in final muted rows reading "see NEXT-DIRECTIONS".

A run log table follows, with columns for run, rubric version, verdict and a one-line note. Omar gets both tables by typing `/wrap-up` in Claude Code.